**Average versus typical savings from showing elapsed time**

Showing elapsed time means appending a running count of seconds, like `[elapsed 252s]`, to an agent's newest `user` message, alongside a sentence that says time matters. Its average savings can be driven by a few outliers. In Anthropic's September 24, 2026, run of Claude Opus 5.5 on 70 physics problems, the single agent's average time fell 14%. All of that drop traced to one problem, where the agent without the changes ran code for roughly half an hour per attempt. With that problem excluded, average time was about equal in both configurations.